A setup script at a yoga-studio scheduling company halts on any AWS error and pages the on-call engineer. While applying for Amazon Bedrock's no-retention program, it stops twice, with different messages.

In the AWS CLI request for zero data retention (ZDR) for end customers, the two errors call for different handling:

```bash
aws iam enable-outbound-web-identity-federation
aws bedrock start-trusted-access-program-account-application \
  --program-identifier anthropic-zdr-platform \
  --region us-east-1
```

`FeatureEnabled` from the first command means that outbound identity federation, which lets AWS confirm to Anthropic that the account is yours, is already on. The script can continue to the second command.

`ResourceNotFoundException` from the second command means that AWS doesn't offer the program to this account. The script should stop there, and the engineer sends the AWS account ID to the Anthropic account team.